Three stacked layers make up the defense that Anthropic says it uses for its AI agents: the model together with its safeguards, the controls that the user runs, and monitoring. Behind this arrangement is Anthropic's assumption that any single layer can fail. John Lopus and Liam Plambeck were to walk through all three in the Anthropic webinar titled "How Anthropic secures its agents."